**Q: I get pulled into meetings constantly. What happens if I have to stop partway through the regulatory-legal setup?**

Say "pause" (or "stop", or "let me come back to this") and your progress is saved. The cold-start-interview skill in Anthropic's regulatory-legal plugin, from the claude-for-legal repository, then has Claude write a partial configuration to `~/.claude/plugins/config/claude-for-legal/regulatory-legal/CLAUDE.md` with this comment at the top:

```
<!-- SETUP PAUSED AT: [section name] — run /regulatory-legal:cold-start-interview to resume -->
```

Fields you haven't answered yet get `[PENDING]` markers, which are distinct from `[PLACEHOLDER]` markers. The skill also has Claude tell you about the pause option up front. To continue later, run `/regulatory-legal:cold-start-interview` again.